For a school district's bus-routing tool, a Rust developer has already uploaded a ridership report and holds its ID. She wants Claude to receive the report and her instruction together, and wonders whether that takes two separate messages.

One message is enough. In the Anthropic Rust SDK, `MessageParam::user([...])` builds a user turn from an array of content blocks, the individual pieces of a message. A reference to a file uploaded through the Files API can come first, with a text prompt after it:

```rust
use anthropic::types::messages::{ContentBlockParam, DocumentBlockParam};

let question = MessageParam::user([
    DocumentBlockParam::from_file_id(&file.id).into(),
    ContentBlockParam::text("Summarize this report."),
]);
```

The two entries are written differently. The document block is converted with `.into()`, whereas `ContentBlockParam::text(...)` goes into the array unchanged. In this code, `file` is the object that `client.files().upload(upload).await?` returned.